**`exclude_deleted_users` on the per-user token usage report**

`exclude_deleted_users` is an optional boolean on `GET /v1/organizations/analytics/user_usage_report`, the legacy Claude API per-user token report for Claude Enterprise organizations. It defaults to false. Set to true, it drops the rows of users who are deleted, meaning those marked `deleted: true`. A page can then come back with fewer rows than `limit`, so keep paginating with `has_more` and `next_page` in the usual way.

```
GET /v1/organizations/analytics/user_usage_report?starting_at=2026-03-01T00:00:00Z&exclude_deleted_users=true
```